**Q: Is there a real measurement of what Claude's Batch API saves, or is "50% off" only a headline number?**

There is one in the Claude Cookbook's cost optimization guide, published August 9, 2026. It sent the same ten insurance claim-triage requests two ways. Sent synchronously, one at a time at standard pricing, they cost $0.7379 in total. Submitted through the Batch API, which processes requests asynchronously within 24 hours, they cost $0.3653, or 50% less.

Input token counts were identical for each claim in both runs; CLM-001, for instance, used 11452 input tokens both times. Output length varied between runs (603 tokens synchronously and 657 in the batch for CLM-001), so each claim's cost wasn't exactly halved. The saving comes from the billing rate, since every token in a batch bills at 50% off.